The external ID of the IAM roles in a Claude Enterprise Frontier Safeguards (EFS) Terraform setup depends on the variable `user_profile_id`:

```hcl
external_id = var.user_profile_id == "" ? "anthropic-efs:${var.organization_id}" : "anthropic-efs:${var.organization_id}:${var.user_profile_id}"
```

Set the variable when the S3 bucket serves one customer of a company that offers Claude to its own customers. The roles then accept only Anthropic's calls for that customer. Never apply such a bucket's file without it, and pass it on each apply unless your copy has the value written in. Left empty, the roles accept calls for the whole organization, possibly including the company's other customers.